`ai-readiness` is a skill in the Private Equity plugin for Claude. It scans a portfolio for the highest-leverage AI opportunities and ranks where operating-partner time should be deployed. As input, the skill ingests quarterly updates and financials across multiple portfolio companies, so its ranking draws on several companies at once.